**Getting a reference without reading the whole tree**

When Claude needs only the search box on a page, reading the full accessibility tree is more than the task requires. The Claude API's browser use tool (`browser_toolset_20260801`, executed by your application) lets Claude describe the element in ordinary words, such as `"search field"`, and get back the matches. No more than 20 elements are returned, each carrying a reference tag in the same format that `read_page` uses for its tree. The member that works this way is `find`, and the description goes in its `query` parameter.